A logistics company tracks its trucks in a niche fleet-management app, and the operations lead wants Claude to answer vehicle questions in Slack. The admin scrolls through the offered services, doesn't find the app, and assumes it is unsupported.

Claude Tag can still connect to it. A connector gives Claude its own credential for a tool, and the **Add a connector** list shows only common services. Any app with an API can be connected.

The admin needs the **Owner** role or the **Claude Tag Admin** permission. Connectors are managed in **Organization settings > Claude Tag** under **Claude's access**, which appears once the **Enable Claude Tag in Slack** switch is on. In the **Add a connector** dialog, the admin selects **Custom connector** at the bottom of the list, then picks the **Credential type** that matches how the fleet app authenticates.